Five summary statistics have to accompany the comparable companies in an initiation report: max, 75th percentile, median, 25th percentile and min. Leaving them out is a named pitfall, "Missing statistical summary". The requirement applies to the comps (comparable companies) table assembled in Task 5 of the initiating-coverage skill, found in the equity-research plugin of Anthropic's anthropics/financial-services repository on GitHub.